Akiko's Java application connects Claude to her company's MCP servers through adapter classes she wrote herself. She is also puzzled by caching that does not behave as she expects, and she wants typed classes for the search results that come back from her Claude Managed Agents work.

One release of the Anthropic Java SDK speaks to all three. Version 2.32.0, dated 2026-05-13, added MCP tool helpers, which she can evaluate as a replacement for her adapters. It added support for the cache diagnostics beta, the feature to try when investigating caching. It also introduced the `BetaManagedAgentsSearchResultBlock` types.

Moving her dependency from 2.31.0 to 2.32.0 or later makes these available. Cache diagnostics was added as a beta, and the search result block types carry the `Beta` prefix in their name.